`response_format` is the tool argument that the mcp-builder skill's Node/TypeScript MCP Server Implementation Guide (SDK v2), in the anthropics/skills GitHub repository, recommends for selecting a tool's output format. The caller of an MCP (Model Context Protocol) tool sets it to Markdown, the default, or to JSON, the alternative. In the guide's sample input schema it is a Zod enum field with a default value:

```typescript
response_format: z.enum(ResponseFormat).default(ResponseFormat.MARKDOWN)
  .describe("'markdown' for readable text, 'json' for structured data")
```